**Q: I'm new to the MCP Inspector's mcpdo tool. Do I need to launch some kind of background service before I run `mcpdo connect`?**

No. In MCP Inspector v2, mcpdo keeps your MCP connections open between commands by handing them to a background daemon called `mcpdod`, and mcpdo launches that daemon for you. The first command that needs it brings it up automatically, whether that is `mcpdo connect` or any other command that works against a connection. You never opt in through a separate "start the daemon" step. The practical consequence is that using mcpdo against a server leaves a process running on your machine after the command returns, and that process is what holds the live connection for your next command.